**Q: Our gateway calls Amazon Bedrock behind the scenes and converts the stream to server-sent events. Bedrock is the backend, so I should set `CLAUDE_CODE_USE_BEDROCK` in Claude Code, right?**

Not necessarily. Once a gateway turns Bedrock's binary event stream into server-sent events, what it serves is no longer the Amazon Bedrock API, whatever runs behind it.

Ask whether the gateway also accepts Anthropic Messages API requests. If it does, connect Claude Code to it as an LLM gateway, using `ANTHROPIC_BASE_URL` in place of `CLAUDE_CODE_USE_BEDROCK`:

```bash
export ANTHROPIC_BASE_URL=https://your-gateway.example.com
```

To stay on the Bedrock API, the gateway has to forward the `InvokeModelWithResponseStream` body and its `Content-Type: application/vnd.amazon.eventstream` header as Bedrock sent them.